After a database restore of self-hosted Claude Managed Agents, scheduled deployments that you paused are resumed by the people who created them: contact those creators and have them unpause whichever ones they wish to keep. A second follow-up concerns a setting disabled in preparation for the restore. That setting is idle cleanup, and you confirm when re-enabling it is safe as part of returning to service.